MCP tunnels give Claude a path to MCP servers located inside your private network. The connection that a tunnel uses is outbound-only. As a result, the network keeps its inbound ports closed while Claude is connected to the servers. This Claude Platform feature applies when the MCP server that Claude should use, such as one for an internal issue tracker, runs on a private network.